Tying each screenshot to a specific test requires extending Anthropic's example Claude Code hooks, because as shipped they track evidence by session: opening any screenshot at all permits one write to the results file. The suggested change has two parts, recording a test ID for each screenshot in `track-read.sh` and matching on that ID in `verify-gate.sh`. That advice comes from the config README describing the verify gate in the repository anthropics/cwc-long-running-agents.